Account information, administered sites, answering rules and extension phone numbers each appear in tool names offered for use in Claude. The five tools are `platform_list_extension_phone_numbers`, `platform_list_answering_rules`, `platform_list_administered_sites`, `platform_read_account_info` and `platform_get_account_info_v2`. They are part of the 24-tool list published on the Claude marketplace for the RingCentral Phone plugin.